**Compliance API time bounds in Claude for Government**

The Claude for Government Compliance API serves 30 days of events. Release 2026.11.19.1 changed how a request selects its time range: a lower time bound, meaning the earliest point that the request should cover, was no longer required. When a caller left it out, the request covered the 30 days the API serves. Before that release, a request needed the lower bound.